Claude for Financial Services Skills, the six specialized Skills for finance workflows such as comps analysis and DCF modeling, are in research preview. They are available exclusively to Claude for Financial Services users who sign up on the waitlist. Anthropic reviews that list periodically and grants access to interested users. Customers on an Enterprise plan should contact their account manager to receive priority access.